Two colleagues at a museum have different jobs this week. One wants to mock up a new exhibition page without installing anything. The other must repair layout faults throughout the ticketing application's existing code.

Anthropic's article "Build responsive web layouts" points them to different tools. For quick prototyping, learning responsive patterns and creating boilerplate, it recommends Claude.ai, which runs in the browser with no setup. The first colleague describes a layout, such as a three-column card grid that stacks on mobile, and receives complete HTML and CSS with viewport configuration and media queries.

For refactoring an existing codebase, the article recommends Claude Code, a command-line tool:

```
npm install -g @anthropic-ai/claude-code
```

The second colleague describes the layout issues, and Claude Code scans the stylesheets, identifies viewport-specific problems and implements targeted fixes directly in the files.